In Anthropic's Claude for Manufacturing plugin, the `daily-production-report` skill is step 2 of Chain 3, "Morning plant pulse (scheduled)". It follows `data-consolidate`, which supplies the consolidated dataset that the report requires. Chain 3 is the plugin's only scheduled chain, and it is read-only throughout, which is the reason it needs no approval gate.